**Delete a Message Batch with curl on the Claude API**

Delete a Message Batch, an endpoint in the Claude API's beta reference, can be called with curl at `api.anthropic.com`. The command below removes the batch whose ID is stored in `$MESSAGE_BATCH_ID`. It sets `anthropic-version` to `2026-10-21` and passes `$ANTHROPIC_API_KEY` as a bearer token in the `Authorization` header. The batch must have finished processing, and an in-progress batch needs to be canceled first.

```bash
curl https://api.anthropic.com/v1/messages/batches/$MESSAGE_BATCH_ID \
    -X DELETE \
    -H 'anthropic-version: 2026-10-21' \
    -H "Authorization: Bearer $ANTHROPIC_API_KEY"
```